**I've been tightening `blocked_domains` so the grader doesn't wander around the web while judging. Is that the right knob?**

You don't need a knob for that. In Claude Managed Agents (beta), the grader in outcome-driven sessions runs without `web_search` and without `web_fetch`. No web tool setting alters this: `allowed_domains`, `blocked_domains`, `max_content_tokens` and `user_location` make no difference to the grader, because it has neither tool. The reverse also holds, so a generous allowlist or an entry with no domain restriction won't give the grader web access. Tune the domain lists for the agents that actually search and fetch, and don't plan an outcome-driven session on the assumption that the grader will open a URL or run a search.